To control where packages come from when Claude Science runs code on a connected cluster, server, or lab machine, configure the mirror on that machine itself. It must be an HTTPS mirror, and Claude finds it in the machine's `PIP_INDEX_URL`, `pip.conf`, or `.condarc`. Credentials for a mirror that requires them go in the `.netrc` file in your home folder there.